**Writing a validator for the `messages` array before it goes to the Claude API. Should it reject anything that doesn't alternate user, assistant, user?**

No, strict alternation would reject valid input. Back-to-back messages with the same role are allowed, and the Claude API combines them into a single turn. The check your validator does need is on the first entry, which must have the role `user`.

This history, typed with the TypeScript SDK, is acceptable:

```typescript
const messages: Anthropic.MessageParam[] = [
  { role: "user", content: "Here is my grocery list: eggs, rice, leeks." },
  { role: "user", content: "Suggest a dinner from it." },
];
```

The two `user` entries are read as one turn. An array that opens with an `assistant` message breaks the first-message rule and should fail validation.